**How to set up frontmatter and inline context for a workflow command**

Anthropic's claude-plugins-official repository includes the plugin-dev plugin, whose command-development skill has a reference file named advanced-workflows.md. That file covers multi-step Claude Code slash command sequences and composition patterns, in which simple commands serve as building blocks that are combined, share state across invocations, and add up to complex automation. Three of its examples show how to pair frontmatter with inline Bash, written as an exclamation mark before a backticked command.

**1. For a command that works on a pull request,** follow the PR review example. It declares `argument-hint: [pr-number]` and `allowed-tools: Bash(gh:*), Read, Grep`, and uses the positional argument `$1` in three `gh` calls:

```markdown
!`gh pr view $1 --json title,body,author,files`
!`gh pr diff $1 --name-only`
!`gh pr checks $1`
```

**2. For a command that records state,** follow the deployment initialization example, which has `allowed-tools: Write, Bash(git:*)`. It gathers two values from git:

```markdown
!`git branch --show-current`
!`git log -1 --format=%H`
```

The state goes to `.claude/deployment-state.local.md`, with `initialized`, `branch`, `commit`, `timestamp` and `status` fields in its YAML frontmatter.

**3. For a command that adapts to conditions,** the pattern called conditional workflow branching, follow the deploy example. Its frontmatter sets `argument-hint: [environment]` and `allowed-tools: Bash(git:*), Bash(npm:*), Read`. Its pre-flight checks run three commands:

```markdown
!`git branch --show-current`
!`git status --short`
!`npm test`
```

This command closes with the question "Ready to deploy? (yes/no)".

In all three examples, the Bash entries in `allowed-tools` name the programs that the inline commands call: `gh`, `git`, or both `git` and `npm`.